When several files in a Claude conversation need to go out together, they do not have to be shared one by one. A user can share many at once, or just one, and get a download link that is ready to pass on. This capability belongs to the WeTransfer plugin in the Claude marketplace.